**Worked example: one session with Omnisend MCP**

Omnisend MCP connects a user's Omnisend marketing work to Claude. This walk-through follows a hypothetical marketer through one session, using only activities that the integration's Claude marketplace listing describes.

**Step 1: Ask about results.** The marketer opens with questions. According to the listing, a user can ask Claude what is working, where customers drop off, and what to improve next. The marketer might type, "What's working in my Omnisend marketing, and where do customers drop off?"

**Step 2: Explore the data.** To follow up on the answer, the marketer looks further into their Omnisend data. Omnisend MCP supports this exploration directly from Claude, so the follow-up stays in the same place as the first question.

**Step 3: Build.** Having picked something to improve, the marketer asks Claude to build a segment and to create a campaign. Segments, campaigns and automations can all be made from Claude with Omnisend MCP, so the marketer could request an automation here as well.

**Step 4: Review the drafts.** The marketer now reads the drafts and edits them. The listing puts this step in the user's hands: "Review and edit your drafts, then decide when to send campaigns or activate automations."

**Step 5: Choose the timing.** The final decision follows the review. For a campaign, the marketer decides when to send it. For an automation, the marketer decides when to activate it.